# Lecture notes: three ways to read a field in the sign-in with Claude discovery document

Signing in with Claude (beta) publishes its configuration in a discovery document at `https://identity.anthropic.com/users/.well-known/openid-configuration`. An endpoint missing from it can be looked up among the endpoint URLs in the general OAuth endpoints and parameters reference. Several of the fields that describe support fall into three groups.

## 1. Fields that state the protocol options

| Field | Value |
| --- | --- |
| `response_types_supported` | `code` |
| `response_modes_supported` | `query` |
| `grant_types_supported` | `authorization_code`, `refresh_token` |
| `code_challenge_methods_supported` | `S256` |

## 2. Fields that list more than one app gets

Two lists are wider than any single app's experience. ID tokens can be signed with `ES256` or `RS256` according to `id_token_signing_alg_values_supported`, but a given app uses one of the two. The `subject_types_supported` list has `public` and `pairwise`, but the `sub` claim that an app receives is pairwise in every case.

## 3. Boolean fields

`authorization_response_iss_parameter_supported` is `true`, and `request_uri_parameter_supported` is `false`. The second value needs care. It says that `auth.claude.com` won't retrieve an authorization request from a URL you host. It doesn't disable pushed authorization requests (PAR), which take two steps:

1. Send the authorization request parameters in the body of a request to the PAR endpoint, `https://auth.claude.com/v1/oauth/par`. The endpoint returns a `request_uri`.
2. Put that `request_uri` in the authorization URL, which is built on `https://auth.claude.com/oauth/authorize`.